**Where the restoring `tool_addition` block travels**

The `tool_addition` block that re-adds a withdrawn async wait tool is delivered according to how the conversation with the Claude Messages API is held. On a message thread, include it in the continue request that sends the tool result. Without a thread, the `system` message containing it stays in `messages` on later requests too.

```json
{
  "role": "system",
  "content": [
    { "type": "tool_addition", "tool": { "type": "tool_reference", "name": "wait" } }
  ]
}
```